**Research mode and usage credits**

Research mode in Claude begins drawing on usage credits once a Pro, Max, or Ultra subscriber exceeds the plan's included limits. Usage credits are the pay-as-you-go balance, charged at standard API rates, that lets work continue past those limits when enabled. Research sessions may consume tokens more quickly because they involve multiple searches and comprehensive analysis.